After deploying a storage stack, a museum's systems administrator searches for a button to check that it works. The museum buys its audio-guide writing tool from another company, which supplied the Anthropic organization id.

With a customer-held Amazon S3 bucket for Enterprise Frontier Safeguards (EFS) on Claude Platform, the company that provided the `OrganizationId` registers the bucket and presses **Test setup**. The customer does not. The administrator's part has three steps:

1. Before deploying, send the vendor the AWS account's ID, the bucket's name and the AWS region.
2. Add `UserProfileId=<user profile ID>` to the end of the `aws cloudformation deploy` command. The vendor has that ID, which starts with "uprof_".
3. Tell the vendor that the deploy is done, so that it can run the test.

Wherever the CloudFormation template mentions the Console or says to contact Anthropic, the museum turns to the vendor instead.